RAINN's planned search sidebar for support specialists is meant to surface information during a hotline conversation, such as the statute of limitations in a given state or the address of the nearest shelter in a given city. CTO William Bondurant said that today a specialist at RAINN (the Rape, Abuse & Incest National Network) has to switch to the internally maintained information database, look the answer up, and return to the conversation. The sidebar's goal is that the survivor doesn't wait.